A general counsel at a software company is hiring a senior executive and wants background on agreements that restrict where executives can work next. She has a new research plugin and is unsure how to phrase a first request.

The README for CoCounsel Legal, the plugin that brings Westlaw Deep Research into Claude for CoCounsel Legal subscribers, gives three example requests on her topic:

1. "Research how California courts have treated non-compete agreements for executive employees since 2020."
2. "I asked you to research California non-competes earlier. Can you now retrieve the full report?"
3. "Follow up on that research: how does Texas law differ on executive non-competes for the same period?"

The first starts a research run with a jurisdiction and a period, the second retrieves the finished report later, and the third extends the work to another state.